**Which side of the exchange is limited**

Instructions flow to Claude and output flows back, and a product can restrict either direction. Restricting the input side alone looks like a meeting recap, where the developer authors the instructions and users receive a summary. Restricting only the return side looks like a shopping assistant that accepts free-form questions and shows nothing except the seller's listings. A fraud check closes both sides, turning a purchase into "approved" or "declined." Claude Platform classifies all three as non-promptable offerings.